Moving from Anthropic's hosted Managed Agents service to a self-hosted Claude Managed Agents server doesn't mean replacing your workers. The ones you have can serve the new server after some reconfiguration. Apply the production-worker changes, compare each session's image with what a custom sandbox image must contain, and start the polling process with `histchars`, `HISTFILE`, and `INPUTRC` set. That polling process also needs a server address, an environment ID, and an environment key. These are `ANTHROPIC_BASE_URL`, `ANTHROPIC_ENVIRONMENT_ID`, and `ANTHROPIC_ENVIRONMENT_KEY`, the `export` values printed by the admin CLI command `cma-server-admin bootstrap`.